During a demo, Claude reveals an exported report in Finder, and the systems administrator at a research lab is surprised, since nothing in her sandbox profile permits that. The lab starts Code sessions in Claude Desktop on 3P on macOS through a corporate launcher, which runs Claude Code inside the lab's own sandbox.

The explanation is that Claude Desktop runs certain tools itself. The tools that act on the Mac, such as showing a file in Finder, never pass through the launcher or its sandbox, and neither do the pull request tools. Editing the sandbox profile doesn't confine them.

She turns both groups off by adding `mcp__ccd_host` and `mcp__ccd_pr` to the `disabledBuiltinTools` setting. Other tools also run outside the sandbox, among them the Browser pane's development server and the Terminal pane's tools, which have their own entries: `mcp__Claude_Browser__preview_start` and `mcp__terminal`.